Between centrifuge runs and incubations, Hye-jin has plenty of ten-minute gaps but almost never a free hour. She abandoned an earlier training program because its sessions were too long and she never got to practice anything.

The format of AI Fluency for Scientists (beta), a Claude Academy course, suits a schedule like hers. Every lesson takes between 2 and 7 minutes, so even the longest fits inside one of her waits. The lesson "Learn what a benchmark is," for example, takes 3 minutes.

The lessons are also mostly practical. The majority are hands-on exercises carried out in Claude, which means Hye-jin should have Claude open while she works through the course and expect to try things herself.